A product operations specialist reports weekly active Claude Code users from request events. Since the fleet moved to v2.1.349 or later, her figure has been higher, and she suspects it includes activity that no person actually asked for.

From v2.1.349, Claude Code's OpenTelemetry export includes `api_request` events for background checks: model validation, quota checks, and API key verification. These can inflate a count of requests or of active users. Each kind is identifiable by its `query_source` value, so she can filter out events where `query_source` is any of these:

```text
"model_validation"
"quota_check"
"verify_api_key"
```

With those three values excluded, neither her request count nor her active-user count includes the background checks. The filter doesn't remove cancelled or failed responses, which v2.1.349 also began logging; those are marked with `request_status` instead.